**Q: How are updates to installed community skills handled in Legal Builder Hub? I worry about a skill changing underneath me.**

Updates get the same trust treatment as installs. In Anthropic's Legal Builder Hub plugin (claude-for-legal repository), you check installed skills for updates with:

```
/legal-builder-hub:auto-updater
```

The auto-updater pins skills to commit SHAs rather than to tags, since tags are mutable. For each update it shows the full diff, including changes to hooks and MCP configuration, and it requires your explicit approval per update before applying anything. The security section of the plugin's README states, "There is no auto-apply mode."